# Design note: when Claude Desktop runs `/usr/bin/ssh`

Administrators who install their own OpenSSH build on macOS or Linux may assume that Claude Desktop uses only that build for SSH remote sessions. While the `sshClientPath` setting is unset, the app also runs the system program `/usr/bin/ssh` in cases such as the three below.

**Reading configuration on a Mac.** On macOS, `/usr/bin/ssh` reads the user's SSH configuration. It makes no connection when it does this.

**A script at the front of the `PATH`.** On macOS or Linux, if the first `ssh` is a script, the work is split. The script makes the connection. The commands, file transfers, and terminals on that connection are run by `/usr/bin/ssh`.

**Local network access denied.** macOS can deny an `ssh` that isn't Apple's access to the local network. When that happens to the first `ssh` on the `PATH`, Claude Desktop 2.9939.2 or later connects with `/usr/bin/ssh`. The consequence for sign-in is that the system program's authentication and `ssh_config` support apply, not those of the build on the `PATH`. If the first `ssh` is a script, it doesn't run for that connection.

All three cases carry the same condition, which is that no installation is pinned. To name the program that Claude Desktop should use, set `sshClientPath` to the absolute path of that `ssh` program. The key requires Claude Desktop 1.46388.1 or later. An administrator who also pins a client on Windows should first check which clients can be named on that platform.